Xero's plugin in the Claude marketplace has four tools for bills, payables (the money a business owes to others) and purchasing:

```
get_bills
get_repeating_bills
get_aged_payables
get_purchase_orders
```

Each of the four names starts with `get_`, and Claude's connection to Xero through the plugin is read-only. They are part of a list of 20 tools.